**Code review flagged my line `covered = control["attestation"] is not None` in a Python job that reads Compliance API Security posture data. What's wrong with it?**

It counts attestations that have stopped counting. The response can keep showing the `attestation` object after it is out of effect, with a `state` other than `in_force` or `null`, such as `review_due`. The control then gets the `status` and `rating` that it would have with no attestation, for example `not_attested` on a manual control.

```python
a = control["attestation"]
covered = a is not None and a["state"] in ("in_force", None)
```

This covers only attestations that the response shows. Kinds that it normally omits, such as Failed (`control_failed`), stay `null` whether or not they are in effect.